**Q: Coding assistant, still on Claude Sonnet 4. Which Claude Sonnet 5.6 migration steps are unique to a model that old?**

A: Two steps appear only for Claude Sonnet 4. Update your text editor tool and your code execution tool, and add handling for the context window stop reason in the code that reads responses. Projects on earlier Sonnet models, such as Claude Sonnet 3.7, follow the Sonnet 4 steps too.

These come on top of changes that Sonnet 4 shares with other older models. On Claude Sonnet 5.6, thinking is always on, and thinking budgets, sampling parameters, prefill, and forced tool use all return errors, so your Messages API requests need those replaced or removed as well.